During a trial, a project lead installed a test version of Claude in Excel under its own identifier. When the production version arrived on the same machine, he was surprised to find his trial conversations already there.

This is expected behavior for the Claude Office add-in, according to the `claude-for-msft-365-install` plugin's export documentation. Each version is installed from a manifest, a file that carries an `<Id>` and the URL Office should load. Storage is keyed on that URL's origin (`scheme://host:port`), and the add-in ID appears nowhere in the storage path.

A pilot manifest and a production manifest with different `<Id>`s that both point at `https://pivot.claude.ai` therefore share one store, because their origin is the same. Giving the pilot its own ID did not give it separate history.